**How much research is actually behind IDC Quanta? I'm trying to get a sense of how the connector pitches itself.**

The IDC Quanta listing in the Claude marketplace gives two figures for IDC's research library: it says the library is built from 60+ years of market intelligence and more than 15 billion data points. The same listing calls IDC Quanta "the technology intelligence fabric for AI-enabled enterprises". Both the figures and that phrase are the listing's own description of the product. The size of the library is separate from what one user can reach, because IDC Quanta, the connector between Claude and that library, only retrieves IDC content that the user is entitled to.